**Need a session now, but the agent's model is retired**

*Another team owns the agent definition and hasn't updated it. Can I run anything in the meantime?*

You can use a session override, which sets the model when you create a session. In Claude Managed Agents (beta), an override with a supported model replaces the agent's retired model for that session. Include the model settings you want alongside it.

The effect is limited to that one session. Creating a session with the same agent version and no override still returns a 400 error, so the owning team should update the agent. The override also has to name a supported model: a request that sets a retired model in a session override returns a 400 error, as does one that sets a retired model on an agent.